**I've got an SMS consent policy in Zoom. How do I see which numbers it covers, and add or remove some?**

One path in the Zoom Number Management API handles all three jobs, and the HTTP method picks the action. According to the Zoom plugin's reference in Anthropic's `anthropics/knowledge-work-plugins` repository, GET lists the phone numbers assigned to the policy (`ListConsentPhoneNumbers`), POST assigns phone numbers to it (`AssignPhoneNumbersToConsent`) and DELETE unassigns them (`UnassignPhoneNumbersFromConsent`).

```
GET    /number_management/sms_consent/{consentId}/phone_numbers
POST   /number_management/sms_consent/{consentId}/phone_numbers
DELETE /number_management/sms_consent/{consentId}/phone_numbers
```

The `{consentId}` placeholder identifies the SMS consent policy, and all three operations belong to the SMS Consent tag.